**Q: I've gone through the policy, governance, cost and monitoring tools for the MuleSoft plugin. Is anything left over that doesn't fit those groups?**

Six more tools appear on MuleSoft's listing in the Claude marketplace. Two of them start with "create": `create_scanner` and `create_omni_gateway`. Another two start with "fetch" and refer to services: `fetch_services` and `fetch_service_facets`. The last pair start with "get": `get_business_group` and `get_mcp_server_state`. Like the others, these are tools of the MuleSoft MCP (Model Context Protocol) server, which the listing says helps an organization scan, discover, govern and manage its API, agent, MCP and LLM ecosystem.